Viewing entitlements through Zoom's Marketplace APIs involves two calls, Get app user entitlements and Get a user's entitlements. Both calls are associated with a plain read permission and with its admin variant. In the classic OAuth scope reference that comes with the Zoom plugin in anthropics/knowledge-work-plugins, those permissions are `marketplace_entitlement:read` and `marketplace_entitlement:read:admin`.